**Finishing an astronomy lecture**

An online astronomy course drafts lectures on a Claude API message thread. One draft paused partway, and the developer is about to resend the instructions and tool definitions to get the rest.

With Resumable Messages (beta), which continues a paused turn from a token, the request is much smaller. It points at the latest paused response, sends empty `messages` and the token, and omits `system` and `tools`:

```json
{
  "model": "claude-opus-5-6",
  "max_tokens": 32768,
  "messages": [],
  "thread": { "type": "continue", "previous_message_id": "msg_01XFDUDYJgAACzvnptvVoYEL" },
  "resumption": { "type": "enabled", "token": "Er0BCkYIBxgC..." }
}
```

Two beta headers go with it: `message-threads-2026-08-12` and `resumption-2026-10-08`. Both belong on every request of the thread, including the first one and not only the resuming ones.